**Full-resolution photos give Claude the best shot, so I should always send originals, correct?** *Same app also takes PDF invoices and CSV exports.*

Not when cost matters. Downscale each image to what the task actually requires before it enters the context of a Claude API request. A job that only needs to recognize the main object rarely calls for the original upload's size.

The invoices and exports take another route: the Files API combined with code execution, which runs code in a sandbox against the file. That pairing suits tables and PDFs where values must be extracted or computed, such as summing invoice lines. If a file has nothing to extract or compute, leave code execution out, because the sandbox then only adds tokens.